**Our internal dashboard sizes ordinary English prompts with `tiktoken` before they go to Claude. If it errs, does it err high or low?**

Low. `tiktoken` is OpenAI's tokenizer, and on typical text it reports roughly 15-20% fewer tokens than Claude actually uses. Your dashboard is therefore making prompts look smaller than they are, and the gap gets much wider once code or non-English text is involved.

Don't use it for Claude estimates at all. Switch the dashboard to the Claude API's token counting endpoint, `POST /v1/messages/count_tokens`, and pass the same model ID your inference calls use, for example `claude-opus-5-6`, since counts depend on the model. The accurate figure arrives in the response's `input_tokens` field.